Building an agent on Claude Managed Agents does not have to begin from a blank description, because quickstart templates exist as starting points. A user who already knows which template they want can select it by name when launching onboarding. For the template called `deep-researcher`, the name goes right after the onboarding subcommand:

```
/claude-api managed-agents-onboard deep-researcher
```